# Switching devices or stopping the stream in the simulator pane

To view a different simulated device in Claude Code Desktop, or to stop streaming the current one while leaving it running, click the device's name at the top of the iOS Simulator pane, a macOS public beta. For switching, pick from the list, which gives every simulator's OS version and booted status. For stopping the stream, choose **Detach simulator**; the pane goes back to showing **Attach simulator**. Detaching doesn't shut the device down, though simulators booted by the desktop app are shut down 10 minutes later.